A Python program that already holds an `agent` object and an `environment` object from Claude Managed Agents (beta) needs one more call to get a weekly run at 20:00 on Fridays, New York time. It passes both IDs, a starting message, the async tools setting and the cron details:

```python
deployment = client.beta.deployments.create(
    name="Weekly compliance scan",
    agent=agent.id,
    environment_id=environment.id,
    async_tools={"type": "enabled"},
    initial_events=[{"type": "user.message", "content": [{"type": "text", "text": "Run the weekly compliance scan."}]}],
    schedule={"type": "cron", "expression": "0 20 * * 5", "timezone": "America/New_York"},
)
```

The result is a scheduled deployment, and the Python SDK method behind it is `client.beta.deployments.create`.